**New to this: since the server holds my conversation in a thread, can I ask it how many tokens the thread has?**

Not through the thread. Message Threads (beta) on the Claude Messages API doesn't support token counting, so a count can't be based on a `thread` reference. Count the full conversation yourself: pass token counting all of the messages together with `system` and `tools`, without `thread`.

Be careful not to count only what a continue request sends. That request contains just the messages added since the previous response and omits `system` and `tools`, so it represents a fraction of the conversation. Use your own complete copy of the history, the same one you keep for replaying after a `thread_not_found` 404.